**What request payload diffing catches**

Diffing consecutive request payloads means comparing the full JSON bodies that an application actually sent to the Claude API, one adjacent pair at a time. For prompt caching, which depends on an exact byte match of the prompt's prefix, this exposes bugs that code review misses. Three typical ones are nondeterministic serialization, a library that reorders keys or fields, and a value that stays constant within one request but changes between requests. Each appears as a divergence in the part of the prompt that both requests should share.